**`client_assertion` in requests to `auth.claude.com`**

`client_assertion` is the field that carries a JWT from your identity provider when a Linked billing back end (Claude Platform OAuth, beta) exchanges an authorization code at `auth.claude.com`. The JWT must list exactly one audience: the **Expected audience** on your OAuth app's **Client authentication** tab. Keep the token in the file that `CLIENT_ASSERTION_FILE` names, and read it from there, as in this Python snippet:

```python
import os
from pathlib import Path

assertion_file = Path(os.environ["CLIENT_ASSERTION_FILE"])
client_assertion = assertion_file.read_text().strip()
```